# How to set up Claude in Chrome to log today's sales calls in Salesforce

Claude in Chrome is a Chrome extension, available to all users on paid plans. These steps prepare it to read Google Calendar and draft Salesforce activity logs.

1. **Install the extension.** You need a paid plan to use it.
2. **Log into both sites.** Sign in to Google Calendar and to Salesforce in Chrome before you give Claude the task. Claude uses those existing sessions to read meetings, look up contacts and create activity records.
3. **Put both tabs in Claude's tab group.** The tab group highlights the tabs that Claude can access. Once you drag Google Calendar and Salesforce into it, Claude can read calendar attendees and look up Salesforce contacts at the same time, with no switching between tabs.
4. **Answer the permission requests.** Claude asks before it visits a new site. For a website that you trust, you can grant a site-level permission, and Claude then works on that specific domain without asking again and again.
5. **Send the prompt.** This one spells out the steps and holds the save until you have reviewed the drafts:

```text
Log my calls from today in Salesforce.

Steps:

  1. Go to my Google Calendar and find today's external meetings (skip internal)
  2. For each meeting, look up the attendees in Salesforce
  3. Create an activity log for each call—I'll provide a quick summary of what was discussed
  4. Format each log with next steps included

Do not submit. Show me everything for review before saving to Salesforce.
```

Have a short summary of each call ready, because the third step of the prompt promises one and Claude builds each log from it.